Two signing authorities are listed for the connection between Claude and a coworking chain's desk-booking tools, and a developer wants to drop the older one today, planning to watch for trouble over the following week.

Trouble would arrive much sooner than that. On a Claude Enterprise MCP tunnel, revoking a certificate authority (CA) takes effect immediately: requests fail on every install that still uses the revoked CA. They go on failing until an Owner (the Owner or Primary Owner role) adds that CA again or the developer replaces it.

The order of work is therefore to establish first that no install of the tunnel uses the older CA, and only then to ask an Owner to revoke it from the tunnel's page under **Organization settings > Tunnels** in claude.ai. On a research preview tunnel, this guidance requires release 3.0.0 or later.